`platform.claude.com/keys/workload-identity` is the Claude Console page that hosts the **Connect workload** wizard for Workload Identity Federation. The wizard creates the federation issuer, the service account and the federation rule in one guided flow. After you open it, the steps run in this order:

1. Choose the identity provider.
2. Fill in the issuer configuration, the match conditions for incoming JWTs, and names for the service account and federation rule.
3. Optionally verify the issuer.
4. Test the connection.

The Admin API manages the same resources programmatically.